**We archived thousands of Claude API citation objects but not the original requests. Can I still work out which ones pointed at PDFs?**

Yes, because the `type` field of each citation identifies the kind of document behind it and determines which location fields are present:

| `type` | Document kind | Location fields |
| --- | --- | --- |
| `char_location` | Plain text | `start_char_index`, `end_char_index` |
| `page_location` | PDF | `start_page_number`, `end_page_number` |
| `content_block_location` | Custom content (text blocks that you split yourself) | `start_block_index`, `end_block_index` |

Filter the archive for `page_location` to find the PDF references. Do the check per citation and not per response, since a single Messages API response can mix all three types when the request held documents of different kinds.